The `agent-identity` directory holds the key that signs agent tokens in a Docker Compose deployment of self-hosted Claude Managed Agents that uses agent identity. At every upgrade, copy it to the new Compose directory using `cp -a`, and add `sudo` if root owns the directory. After the copy, make your `volumes:` edit again in the new `docker-compose.yml`.